A network technician gets a ticket from a developer whose Remote Control connection in Claude Code stops with an error on the office network, which routes traffic through a proxy. It had connected before the latest update.

Claude Code 2.1.326 changed how Remote Control goes through a proxy. Its requests now use a CONNECT tunnel, and a proxy that refuses CONNECT stops Remote Control with an error. The technician's first check is whether the office proxy permits CONNECT for this traffic.

If he needs more detail, the developer can run Remote Control with `--verbose`. In 2.1.326 the session debug logs written under that flag moved, and they now go to `~/.claude/child-logs/`, so that is where to look for them.